A build script at Sofia's robotics company reads `ALL_PROXY`, which her container image defines. Inside coding sessions the variable has vanished, and so has a lowercase `http_proxy` that she never set on the runner herself.

Her Claude Code self-hosted runner (public beta, Team and Enterprise plans) was started with a proxy-authorization flag: `--proxy-authorization-command` or `--proxy-authorization-file`, both requiring Claude Code v2.1.238 or later. In that setup a session reaches the egress proxy only through the runner's listener, a forward proxy on `127.0.0.1` that adds the `Proxy-Authorization` header.

The runner adjusts each session's environment in three ways. It removes `ALL_PROXY`, it removes any spelling of `HTTPS_PROXY` or `HTTP_PROXY` that the operator didn't set, and it pins `NO_PROXY` to the runner's own value. Sofia changes the script to read the proxy variable she did set, which now points at the listener.